On long or hard work, the Claude model with the higher price per token (the unit of text that usage is counted in) can turn out to be the cheaper way to finish. The explanation is turn count: greater capability frequently means a difficult job is completed with fewer exchanges. The figure that captures this is cost per task, which deserves more weight than the per-token rate and partly explains Anthropic's recommendation to begin with Opus.